**Q: I keep tweaking my Agent SDK agent and honestly can't tell if it's getting better or worse. Is there a low-effort way to check?**

There is a manual routine that Anthropic's Agent SDK workshop (Python) recommends as a starting point. First, write down 5–10 test prompts that cover what the agent should handle. Then run them after each config change and score each one pass or fail by hand. Finally, look for regressions, meaning cases that got worse after a change. For instance, check whether enabling a sub-agent, a worker the main agent delegates to, hurt any result. The workshop notes that the Claude Agent SDK has no built-in eval harness yet.